The Video SDK iOS 5-Minute Preflight Runbook in the partner-built Zoom plugin (Anthropic's knowledge-work-plugins repository) asks developers to confirm that a Zoom Video SDK iOS app follows this lifecycle order:

1. Initialize the SDK client/context and register event listeners.
2. Generate or fetch the session token from the backend.
3. Join the session and establish media streams.
4. Handle participant, media and control events during the active session.